**A blocked write to a file that isn't your settings file**

Claude Code can report that writes to settings files are blocked even when the path is not one of your settings files. Check how the file relates to the session. If you supplied it through the `--mcp-config` or `--agents` flag, Claude Code treats it as a settings file, so the change is yours to make by hand. If it is the stored copy of server-managed settings, or a file kept alongside that copy, the change goes through an Owner, who makes it in server-managed settings. Both cases apply while `permissions.blockWritesOutsideWorkingDirectories` is on.